**Got a sample prompt for a daily scheduled check in Claude Tag?**

This message sets up a routine, Claude Tag's term for work that Claude repeats on a schedule:

```
@Claude every weekday at 9am, compare the onboarding tracker with what was said in this channel yesterday, and post only what needs attention: anything overdue, and anything the thread says has slipped that the tracker still shows on time. Name the owner, link the message, and suggest a next step. If nothing needs attention, post nothing.
```

The request gives the schedule, the two things to read, the problems to look for, the contents of each flagged item (owner, link, next step), and the behavior on a quiet day. A routine runs with the tools connected to its channel.